The fix worked, but the bill stayed flat. A developer of a Claude-powered product-catalog tagger had added a standing directive telling Claude to skip a redundant step. Transcripts confirmed the step disappeared, and cost per item was unchanged.

The directive's own tokens explain it. A standing directive rides every request, so it must net positive against its own mass. A cost-saving prompt edit should be charged for its tokens at the real cache-adjusted price, meaning the price that reflects how much of that input is read from cache. In one measured case, a 650-character directive produced exactly the predicted behavior change and still only tied on cost, because its per-request mass canceled the saving.

Before adopting such an edit, the developer should price the added tokens per request using the cache-read rate for the model in use, which differs by model, and subtract that from the expected saving.